**A fresh prompt cache in Claude Code without running `/model`**

An uncached turn can follow a model change that you never typed into Claude Code. Toggling plan mode normally leaves the cached prefix intact, because its instructions are appended as conversation messages, but the toggle can also move the session between Opus and Sonnet when `opusplan` is in use. A flagged request can likewise land the session on a fallback model through automatic model fallback. Caches are separate per model, so in both cases the following request starts caching over again.